Connecting a Kubernetes cluster to the Claude API with Workload Identity Federation (WIF) takes three Anthropic resources: a federation issuer, a service account and a federation rule. Whoever performs the setup must be allowed to create all three in the organization. The values can go to the Admin API, or a wizard in the Claude Console can create the resources. To reach that wizard, open `platform.claude.com/keys/workload-identity`, the Workload identity page, then click **Connect workload** and pick the **Kubernetes** tile.